A Rust developer calling Claude Managed Agents does not write the beta header by hand. The Anthropic Rust SDK supplies it from inside the Managed Agents methods. To find those methods, start from the client's beta namespace: creating an environment goes through `client.beta().environments()`, creating an agent goes through `client.beta().agents()`, and the other Managed Agents resources share the same `client.beta()` prefix.